# Required, recommended and scANVI-specific fields in an scvi-tools AnnData object

The scvi-tools skill in Anthropic's Bio-Research plugin comes with a data preparation reference that sorts the contents of an AnnData object (`adata`) into three tiers.

| Tier | Field | Contents |
|---|---|---|
| Required | `adata.X` or `adata.layers["counts"]` | Raw integer counts (sparse OK) |
| Required | `adata.obs` | Cell metadata DataFrame |
| Required | `adata.var` | Gene metadata DataFrame |
| Recommended | `adata.obs["batch"]` | Batch or sample identifiers |
| Recommended | `adata.var["highly_variable"]` | Boolean mask of highly variable genes |
| For scANVI | `adata.obs["labels"]` | Cell type annotations |

The required tier asks for the counts and for the two metadata tables as a whole. The recommended tier names one particular column in each table: a batch column among the cell metadata and a true-or-false flag for highly variable genes among the gene metadata. Neither column is mandatory.

The third tier applies to scANVI, the model that is set up with cell type labels. Not every cell has to carry a known type, since the reference allows the value "Unknown" for unlabeled cells.

The count requirement offers two locations, and the choice matters when `adata.X` has been normalized. In that case the reference lists the error "X should contain integers", gives normalized data in X as its cause, and prescribes `layer="counts"` as the solution. That layer is created before any normalization:

```python
adata.layers["counts"] = adata.X.copy()
```